**Permission modes in Claude Desktop's Code tab**

Permission modes decide whether Claude Code stops to ask you before it edits files, before it runs commands, or before both. Two controls switch the mode, and you use whichever one your window shows: the mode selector in the row beneath the prompt box, or the **Permission mode** entry in the prompt box's **+** menu. The full set may not be offered in an organization, because enterprise admins can restrict which modes are available.